An architect at a travel-booking company is drawing a data-flow diagram for an itinerary agent. She needs to label whether anything from an agent run stays on the provider's side afterward.

With Claude Managed Agents (beta), it does. Sessions store conversation history, sandbox state and outputs server-side, so the product is not currently eligible for Zero Data Retention (ZDR). Transcripts persist until the developer deletes them.

The one exception is self-hosted Claude Managed Agents under Legacy ZDR. That option runs the whole Managed Agents service on the customer's own infrastructure, and the customer stores the session data. It differs from a self-hosted sandbox, which is only an environment setting for where sessions run. For a standard deployment, she marks the agent as not ZDR eligible and notes that sessions can be deleted through the API at any time.